**Do local sessions keep being captured during a Compliance API pause?**

*We run Claude Enterprise and I've worked with the Compliance API for a while. If we toggle it off on Friday and on again Monday, are the weekend's local session transcripts held somewhere until we return?*

They aren't. For Claude Enterprise organizations, transcript content from local sessions isn't captured at all while the Compliance API is off. On Monday, capture resumes from the point at which the toggle goes back on. Whatever transcript content fell between Friday's switch-off and that moment is unrecoverable.

The behavior you're describing, where data is recorded but temporarily unreadable, applies to Access Transparency events in enrolled organizations. It doesn't apply to local session transcripts.